A `thinking` block from Claude Opus 5.6 or Claude Sonnet 5.6 can lack its summary when the reasoning is interrupted. On the Claude API, these models deliver the summary requested with `display: "summarized"` after the block's reasoning ends. A refusal, an error, or a limit like `max_tokens` that stops the reasoning early leaves the block without one. Streaming and non-streaming requests behave the same way here.